**Claude Code debug log line: `<name value> is not shown for <skill>`**

`<name value> is not shown for <skill>` appears in Claude Code's debug log when the refused name is the `name` field in a skill's frontmatter. Unlike a refused directory name, this doesn't stop the skill from loading. What is lost is the `name` value itself: the `/` menu doesn't display it, and typing it doesn't invoke the skill. This is one of two outcomes behind the startup notice "skill or command name refused".